The `inference.model_id_overrides` map is available on a self-hosted Claude Managed Agents server with the `bedrock`, `vertex`, and `foundry` providers only. Each key is a model ID, and each value is the exact ID that the provider expects for that model. Under `foundry`, the value is a deployment name. The map has no default and no environment variable, so it is written in the server's YAML settings file.